Inside a code editor plugin, engineers highlight a vulnerable function and wait while Claude Mythos 5.2 writes out a fix. To shorten the wait, the plugin's author has been telling the model to skip explanations, and users miss them. He does not want to change models.

Fast mode addresses this directly: it delivers faster output from Claude Mythos 5.2 in Messages API requests, which are what the plugin sends with the model ID `claude-mythos-5-2`. The trade-off is cost, because fast mode comes at premium pricing. The model's base rates are $8 per million input tokens and $40 per million output tokens, and its comparative latency is rated moderate. A sensible split is to pay the premium where an engineer is watching the reply arrive and leave background jobs at base rates. Claude Mythos 5.2 itself is limited to organizations verified through Anthropic's verification programs.